# Upgrade Note: Making an Existing Session Loop Aware of Workflow Runs

Turning on dynamic workflows, through the `workflows` setting in an agent's `multiagent` block, lets a Claude Managed Agents agent write programs that run many agents. Each execution is a workflow run. The feature is in beta (header `managed-agents-2026-04-01`). A Python loop that breaks on the first `session.status_idle` needs these changes.

**Confirm the order of calls.** Open the stream, send the message from inside it, and then branch on `event.type`.

```python
with client.beta.sessions.events.stream(session_id) as stream:
    client.beta.sessions.events.send(
        session_id,
        events=[{"type": "user.message",
                 "content": [{"type": "text", "text": "Review the files in /tickets."}]}],
    )
    for event in stream:
        match event.type:
            case "workflow_run.created":
                open_runs[event.workflow_run_id] = event.name
                for phase in event.phases:
                    phase_names[event.workflow_run_id, phase.id] = phase.name
            case "workflow_run.status_ended":
                open_runs.pop(event.workflow_run_id, None)
                print(event.result.type)
```

**Add run bookkeeping.** `open_runs` and `phase_names` are two dictionaries that start empty. A run enters `open_runs` under its `workflow_run_id` when created and leaves when it ends, at which point `event.result.type` reports the ending. To display progress, add a case for `workflow_run.phase_started` that looks up `(event.workflow_run_id, event.workflow_run_phase_id)` in `phase_names` and shows the phase ID when the lookup misses.

**Tighten the exit.** The excerpt has no exit yet. Treat the work as done only when `open_runs` is empty and a later idle carries `end_turn` that your own request didn't cause.

**Adjust expectations for outcomes.** In a session with a defined outcome, evaluation doesn't begin as long as any run is open, whether running or idle. An interface that shows evaluation progress will have nothing new to show during that period. The turn in which the agent reads the run's result can start an evaluation.